A scheduled task's usage tags (beta) in Claude Desktop on 3P are filled in on the task's form, and every run of the task gets them. Usage tags are labels that an administrator defines so the organization can see what work costs; tagging scheduled tasks needs Claude Desktop 19.28495.1 or later. When Claude schedules a task itself, that task takes the tags of the chat or session that made it.